**Checklist: what to settle before round 1 of a Claude cost-reduction search**

Use this list when an eval exists and the goal is a cheaper Claude model × effort configuration at equal or better quality. The grid has model tiers as rows and effort notches as columns, and each cell is one tier at one effort.

1. **Finish the round-0 diagnostic while grid spending is still zero.** Note its three signals: output-token share, turns per task, and effort sensitivity.

2. **Assign repeat runs from those signals.** A workload that is heavy on output, runs over multiple turns and responds to effort should be expected to find its winner near the low-effort cells of the top rows. Reserve repeats for those cells.

3. **Run the cost-plausibility screen on every candidate tier.** The screen decides whether a tier stays in the grid or moves to the above-grid extension, where it serves as a quality probe.

4. **For each tier you intend to move out, confirm both conditions.**
   - Every projection within the documented error band leaves the tier's low cell at or above the medium cell of the next tier down.
   - No token-economy evidence, measured or reported, suggests that the tier spends few enough tokens to close the gap in this workload's regime.

   If either condition is unmet, the tier remains in the grid.

5. **Write the screen's outcome into the pre-registration.** Record the verdict and the basis for it, alongside the quality floor that is also fixed before round 1.